# How to use the plugin, diagnostics and task changes in Claude Code 2.1.285

These steps cover features that Claude Code 2.1.285 added or changed. The first five apply to VS Code.

1. **Install a plugin that has options.** Open the Manage plugins dialog and install the plugin. A plugin options form asks for the options that are unset. To change them later, use the gear on the plugin's row.

2. **Recover from a failed plugin action.** Read the popup that opens. It explains what went wrong and, where there is a fix, offers it.

3. **Remove or disable something.** Expect a question first. The dialog asks before removing a marketplace or turning off a plugin that your project's shared `.claude/settings.json` turns on.

4. **Have Claude look at current errors.** Ask Claude in the panel about the errors and warnings in VS Code's Problems panel. An on-demand diagnostics tool lets it read them at any time, not only right after it edits a file.

5. **Check a restored tab after a window reload.** Look under the tab's last message. If the reload interrupted that message and no reply will follow, a note there says so.

6. **Find Claude Code's own background work.** Run the tasks command:

```
/tasks
```

Background work that Claude Code runs for itself is folded under a single row labeled "System tasks". Press Enter on that row to show the tasks inside it.